An `https://` prefix is enough to break authentication when Claude Platform MCP tunnels (research preview) are installed with Helm and programmatic access. The Claude Console proposes `https://api.anthropic.com` as the audience of a new federation rule, the chart defaults to the bare `api.anthropic.com`, and the comparison between them is exact. Either side can be adjusted so that they agree. On the rule, drop the scheme; on the chart, supply the full URL through the `values.yaml` key `api.wif.audience`.

```yaml
api:
  wif:
    audience: "https://api.anthropic.com"
```